In VS Code, the Desktop app, and the Agent SDK, Claude Code versions before v2.1.299 handled one group of images differently: those you attached while Claude was working. They skipped the resizing that other attached images receive and went to the API at their original size. In long conversations this produced repeated image errors. If such errors keep returning, update Claude Code.